# Decision Guide: Making Feedback Synthesis Repeatable in Claude Cowork

After Claude Cowork has produced one good Voice of Customer (VoC) brief, four features carry the work forward. Each answers a different need, and they can be combined.

**You will run the synthesis again next quarter: create a project.** Making a project from the working folder keeps the sources, instructions and memory attached between runs.

**You want your own standards applied each time: customize or save a skill.** A plugin skill such as `/synthesize-research`, from the Product Management plugin, is a starting point. You can edit it with your own practices and expertise, or save what you did in the task as a skill of your own:

```
Make what we've done in this task so far into a skill, or edit the /synthesize-research skill with my feedback.
```

**You want the brief ready before each roadmap review: schedule it.** Feedback piles up between planning cycles whether or not anyone reads it. Ask Claude to set up a scheduled task, or open Scheduled in the sidebar. A request can look like this:

```
Set up a scheduled task for every Friday at 4pm: run /synthesize-research against Product/voc-<current-quarter> plus the live Slack and Zendesk sources, and write the brief to that folder as voc-brief-<date>.md.
```

**Several product managers write briefs: share the skill.** Once the customized `/synthesize-research` holds your severity scale, standing sources and brief format, sharing it with teammates means everyone clusters feedback the same way. Roadmap review then reads one consistent VoC page, whichever area it covers.